**I'm new to Claude plugins and was looking at MSApps Python LSP. What actually comes with it? Is there anything in there that runs on my own machine?**

The Claude marketplace listing for MSApps Python LSP, the plugin from MSApps that supplies Python code intelligence through the Pyright language server, shows two items under "What's included." The first is the `python-lsp` skill, which tells Claude to use it when Claude needs semantic intelligence on Python source, such as type errors or go-to-definition. The second is a component named `python`, and this is the part that answers your question: the listing labels it "Runs on your computer." Adding the plugin therefore brings both the skill and a component that runs on the user's own machine.